The `/diff` command in Claude Code is a toggle that opens a diff panel, a view of changed lines, beside the conversation. It works this way in fullscreen mode. Once open, the panel shows the user's uncommitted changes as Claude edits, so the conversation and the pending modifications are visible next to each other. The command is entered as follows:

```
/diff
```